**After moving to `client.beta.messages.create` for compaction, which TypeScript types do I use for the history and for pulling out the reply?**

Use the beta types under `Anthropic.Beta`. Compaction is the Claude API's beta server-side summarizing of earlier context, available on Fable / Mythos 5/5.1/5.2, Opus 4.6+ and Sonnet 4.6+. In `@anthropic-ai/sdk`, type the history as `Anthropic.Beta.BetaMessageParam[]`, and find the text with a type guard, a predicate that narrows a block to `Anthropic.Beta.BetaTextBlock`:

```typescript
const messages: Anthropic.Beta.BetaMessageParam[] = [];

// after the client.beta.messages.create call:
messages.push({ role: "assistant", content: response.content });

const reply =
  response.content.find(
    (b): b is Anthropic.Beta.BetaTextBlock => b.type === "text",
  )?.text ?? "";
```

The `?? ""` yields an empty string when no text block is found. The history receives the full `response.content`, because `compaction` blocks must be preserved.